**Whose job is it to keep one tool run from interfering with another?**

*We're evaluating self-hosted sandboxes for Claude Managed Agents. Anthropic handles multitenant isolation, so I figured per-tool separation came along with it.*

Those are different things. In every Managed Agents environment (the feature is in beta), Anthropic secures the parts it runs: session and work queue integrity, multitenant isolation, and agent-context minimization. Its security boundary stops at your sandbox. Inside that boundary, Anthropic doesn't separate individual tool executions from each other, and how you isolate them is entirely your decision and responsibility. Tools run with whatever permissions your process has, so apply least privilege to the process user and mount only the directories the tools require.